Kenji, a DevOps engineer, prepared a setup script and environment variables for Claude's sessions and wrote workspace-wide instructions about code style. In the Slack channel shared with a contracting firm, Claude acts as though none of that exists, though it does obey the instructions written for that one channel.

This is how Claude Tag works in a Slack Connect channel, a channel shared with another company. When it answers there, Claude follows the channel's own instructions. It has no connections, repositories or instructions from the workspace or from the **Slack** page under **Claude's access > Channels**. The environment set on the scope doesn't apply either, and the session runs on the standard environment.

Kenji can put the style rules in the channel's own instructions, which he should treat as available to the contracting firm.